**Capital letters didn't shorten the thinking**

The system prompt of a coding agent for a ferry timetable app now shouts, in capitals, that the model should keep its reasoning brief. Token counts from Claude Sonnet 5.5 have barely moved.

Wording is the wrong lever. Asking Claude Sonnet 5.5 in the system prompt to think less doesn't reliably reduce its thinking. Lowering the `effort` level, the main control over how much it thinks, is the way to get less.

Before dropping the level, the developer should expect changes in how the agent completes its work. At `low`, Claude Sonnet 5.5 keeps thinking short and can skip verifying a change, so a timetable fix may arrive unchecked. At both `low` and `medium`, it's more likely to stop on a long agentic task and check in with the user before the work is complete.